**Q: I've got a Vercel account already, so I was going to generate a token from it and paste that into Claude Tag. Any reason to do it differently?**

Yes, use a separate seat. The Vercel access token for Claude Tag should be created from a dedicated team member seat in Vercel, and it should be scoped to the team rather than to your personal account. Claude connects to Vercel with its own credential, not a person's, and this token is that credential. Vercel's guide to creating the token is at https://vercel.com/kb/guide/how-do-i-use-a-vercel-api-access-token. When you have the token, enter it in the "Claude's access token" field of the Vercel connect form in Claude Tag.